**A test run got cut off at shutdown. Should the result tell Claude that the tests failed?**

No. The status is `failed`, but the text should say that nobody knows how the run turned out. Anthropic's "Build an async tool loop" tutorial, which runs slow tools in the background through the Claude Messages API, ends each call that it stops this way. In the Python version, where `tool_use_id` is the stopped call's ID, a stopped run of the `api` package produces:

```python
{
    "type": "tool_result",
    "tool_use_id": tool_use_id,
    "content": "api: This tool call was stopped before it finished. Its outcome is unknown.",
    "status": "failed",
}
```

The content opens with the package name, which identifies the work, and then reports the outcome as unknown.